**Q: I assume Anthropic pulls GPS or Wifi positioning from my staff's devices when they use Claude for Work. Correct?**

That assumption is mistaken. Anthropic currently does not collect precise location data from its users, and that includes location inferred from GPS, Wifi or Bluetooth.

What commercial products such as Claude for Work and the Anthropic API do use is coarse-grained location. For features like web search, Claude may determine a city or region from the IP address, and that use can be disabled. Separately, Anthropic infers a country or region from IP address and other signals for security and anti-abuse, and that use can't be toggled off. Neither of these is GPS-style precise positioning.